Holding on to a Zoom Video SDK raw frame and later letting it go is handled by reference counting. Code first asks whether a reference may be taken by calling `CanAddRef()`, which answers with a `bool`. It takes the reference with `AddRef()`, another `bool`-returning call, and gives it up with `Release()`, whose return type is `int`. The partner-built Zoom plugin in anthropics/knowledge-work-plugins lists these three as methods of the `YUVRawDataI420` frame class.